**Files that Claude Desktop deletes at launch from version 5.1231.0**

Starting with version 5.1231.0, Claude Desktop on 3P removes certain files from session folders when it launches. The cleanup concerns in-app Google sign-in, the option where users reach Google Cloud's Agent Platform (formerly Vertex AI) with their Google account. Earlier versions saved the Google refresh token, the credential stored after a successful sign-in, to disk in every session's folder. The file that held it, and that newer versions delete, is named `.gcp-credentials.json`.